Many people can manage the investigator agent, but the review agent is managed by just a few. Product manager Eric Liu offered that contrast when Anthropic asked how teams make sure agents running mostly on triggers act safely. The difference is possible because permissions, contexts and automations can be set per agent. It reflects the setup Liu described at Notion, where investigating, planning and building each have their own Claude agent.